**Why a `claude.cmd` path may be rejected after an upgrade**

Older releases of the Python Claude Agent SDK launched a `.bat` or `.cmd` file on Windows by way of `cmd.exe`, with nothing to stop them. An application that used npm's `claude.cmd` shim as its Claude Code CLI was not refused at the time, while newer releases reject it as a security measure. The unchecked behavior belonged to versions of `claude-agent-sdk` earlier than 0.2.124.